**The prefix check on Claude Fable 5.2**

The prefix check runs on each Messages API request to Claude Fable 5.2 and catches edits to a conversation's earlier content. It fails when you change `system`, `tools` or earlier messages mid-conversation and then send back thinking blocks that followed the change. By default, the failing request receives a 400 error whose message includes:

```text
Invalid `signature` in `thinking` block. The block is bound to a different conversation.
```

Retrying with the same request body doesn't clear the error.